To show Claude's answers in a web or mobile app without exposing the secret API key, route all traffic through a backend. The app talks only to that backend; the backend attaches the key it stores securely, calls the Anthropic API, and passes the generated text back for display in the user interface. This app-to-server-to-API arrangement is the secure architecture for applications built on the Anthropic API.